**Q: Can I attach a browser toolset halfway through a run with `add_tools()`?**

No. A runnable toolset, such as a browser or computer toolset, can be neither added nor removed during a run, and an Anthropic Python SDK tool runner keeps the toolsets it was created with. Pass one when you create the runner if the run will need it.

With the `inline-tools-2026-09-15` beta, `runner.add_tools()` accepts function tools and raw tool definitions, as `tool_runner(tools=...)` does, and the model receives the full definition in both cases. It doesn't accept three things: a runnable toolset, a raw definition of a toolset the runner already has, and a tool whose name matches one of the runner's toolsets.